Two symptoms point to the same gap on a self-hosted Claude Managed Agents server: a new vault credential of type `wag` isn't accepted, and calls under an existing `wag` credential fail. Both occur when the server has no list of OAuth authorization servers to ask for an agent's access token. Workload authorization grants read that list from `agent_identity.wag.authorization_servers`, which can be set only in the settings file. Adding it isn't sufficient alone, since the agent identity settings and `mcp.allowed_hostnames` entries must be in place too.